# Troubleshooting `Anthropic.Foundry`, the Foundry package of the Anthropic C# SDK

## No SDK spans reach the tracer provider

A span is one timed operation in an OpenTelemetry trace, and the tracer provider is the part of the application that collects spans from named sources. For the native tracing introduced in version 0.8.0 (2026-10-14), check two things.

First, confirm that the tracer provider has the SDK's source added under this exact name:

```
com.anthropic.sdk.csharp*
```

Adding it was the step that release gave for getting the SDK's spans.

Second, look for either of the two off switches described with 0.8.0. Search the code that initializes the client for `OpenTelemetry = false`, and check whether `ANTHROPIC_OPEN_TELEMETRY=false` has been set. Each of them disables tracing, so remove whichever is present if spans are wanted.

## `EnvironmentUrl` is not found on the client

Check the installed version of `Anthropic.Foundry`. `EnvironmentUrl` joined the client in version 0.3.0, released on 2026-01-06, so earlier versions predate it.

## Something stopped working after moving to 1.0.0

Version 1.0.0 came out on 2026-10-21 with support for a new API version, also named 2026-10-21. Its release notes placed that addition under breaking changes as well as under features. When a problem begins right after this upgrade, the new API version support is the declared breaking change and the first place to investigate.